To get Pyright onto a machine for Python type checking in Claude Code, a developer can pick among pipx, pip and npm. The pipx route carries the note that it is recommended for CLI (command-line) tools, while the npm route installs the package globally with the `-g` flag.

```bash
# pipx (recommended for CLI tools)
pipx install pyright

# or pip
pip install pyright

# or npm, globally
npm install -g pyright
```

All three commands come from the installation instructions for pyright-lsp, Anthropic's Pyright plugin in the `anthropics/claude-plugins-official` repository.